Tracing a passage of extracted text back to its page in the original document relies on `=== [page N] ===` markers placed between pages. The doc-extract skill of the Claude for Healthcare plugin inserts these anchors into its `text` output for paged formats. When an extraction has no such markers, the JSON result leaves out the `pages` field, so callers should not expect it on every result.